An opera-surtitling company is picking a European home for a new service that drafts translations with Claude. The shortlist says London, Paris or Milan, and the lead developer prefers sending every call to one named region with nothing routing it elsewhere.

On Claude in Amazon Bedrock (the Messages API on `bedrock-mantle`), that preference narrows the choice to two places, and neither is on the shortlist. Stockholm (`eu-north-1`) and Ireland (`eu-west-1`) are the only European regions marked "In-region only", the label for direct single-region routing without an inference profile.

All eight `eu-` regions, including those two, list Global and EU: Frankfurt, Zurich, Stockholm, Milan, Spain, Ireland, London and Paris. Global routes across all available regions. EU is an inference profile that routes across multiple regions within that geography. The company either adds Stockholm or Ireland to its shortlist, or keeps London, Paris or Milan and uses EU or Global.